**Q: Which license covers the third-party fonts listed in Anthropic's skills repo, like JetBrains Mono and Lora?**

They are under the SIL Open Font License (OFL) Version 1.1, dated 26 February 2007. The THIRD_PARTY_NOTICES.md file in the anthropics/skills GitHub repository lists the fonts with their copyright notices and then reproduces the license text. IBM Plex Mono, JetBrains Mono, Geist Mono, Lora and Work Sans are among the fonts named there. The same file also holds notices for non-font components under other licenses, such as Pillow 11.3.0 under the MIT-CMU License (HPND), but the fonts it lists all appear under OFL 1.1.